The owner of a gardening-advice app hands a developer a spreadsheet of 90 plant-nursery sites, some listed twice, and asks that the agent search only those. Paid users should get open search, so the developer plans to send an empty list for that tier.

Both plans break the limits of Claude Managed Agents. On a `web_search` or `web_fetch` entry in the `configs` of `agent_toolset_20260401`, an `allowed_domains` list (only these hosts) or `blocked_domains` list (never these hosts) holds 1 to 64 domains. Each domain is 1 to 255 characters, and a repeated domain is rejected. The spreadsheet has to be deduplicated and cut to 64 entries or fewer.

An empty list is rejected as well. "No restriction" is expressed by leaving the field out or sending `null`:

```json
{
  "type": "agent_toolset_20260401",
  "configs": [
    { "type": "web_search", "name": "web_search", "enabled": true, "allowed_domains": null }
  ]
}
```